CLAUDE.md gives a Claude Agent SDK developer one place to define project context, team preferences or standards, so they need not be supplied again in each interaction. The Claude Cookbook tutorial "The chief of staff agent" (September 12, 2025), written in Python, names two benefits of this memory and instructions file: the agent behaves consistently, and token usage falls because redundant explanations are avoided.